Every turn exchanged while a summary is pending still lands on top of the entire unsummarized conversation. If three more turns come in before the summary is ready, the context window must fit the old messages plus those three, because the old messages are removed only at the swap. A Claude API application allows for this growth by sending its summary request while room remains. Leaving that room is a requirement of background compaction, also called async compaction, which is in beta.